**Q: The claude-quickstarts Slack bridge dies with `FATAL: no agent or environment ID`. I already ran `ant apply agents environments` once, from my home folder, so that can't be the cause, can it?**

It can. The bridge reads the Managed Agents agent and environment IDs from `claude-lock.json` beside `package.json`. If you ran the command from another directory, the lockfile was written there instead.

The same error appears when the command was never run in the bridge directory, or when it stopped partway and the lockfile lacks one of the two IDs. The fix is the same each time: run it again from the bridge directory and read any error it prints.

```bash
cd managed-agents/slack
ant apply agents environments
```